A team that grows partway through its contract year pays for the new people at once, and only for the months left. If 10 seats join a January 1 plan on April 1, the bill for the rest of the year arrives immediately. Shrinking works differently: a self-serve plan doesn't allow seat removal mid-term. These are the rules for seats on Claude Enterprise, where the initial seat count is charged upfront when the annual billing cycle begins and additions are prorated.